Trimming the condition block from the key policy may look like a harmless simplification, but an AWS KMS key whose policy lacks it won't pass verification in Claude. The block matches the encryption context against the Anthropic organization ID, which fills the `<ORGANIZATION_UUID>` placeholder:

```json
"StringEquals": {
  "kms:EncryptionContext:anthropic:org_uuid": ["<ORGANIZATION_UUID>"]
}
```

In the policy for customer-managed encryption keys (CMEK), this condition belongs to the `AllowAnthropicCMEKCrypto` statement.